**Overview tab and User profiles page: how far each Unlink reaches**

The **Overview** tab of an app and the User profiles page both let you unlink a Linked billing customer in the Claude Console (Claude Platform OAuth, beta). They differ in reach.

| Place | Where **Unlink** is | What it ends |
| --- | --- | --- |
| App's **Overview** tab | The customer's row menu under **Linked customers** | The connection to that app only |
| User profiles page | A profile's row menu, or the top right of its page | The profile's connections to all of your apps, including test apps |